**Surely every Claude model and surface supports browser use by now?**

*There's no beta header, so I took it as universal and put it in our Managed Agents design.*

The missing beta header doesn't mean that. The browser use tool, `browser_toolset_20260801`, which lets Claude drive a browser your application runs, isn't available in Managed Agents, so that design has to change. Model support is also a defined list:

- Claude Opus 4.8 and later
- Sonnet 5 and later
- Haiku 5.5
- Fable and Mythos models

To use it, choose one of those models, add `{"type": "browser_toolset_20260801"}` to the `tools` of your Claude API request, and run the browser in your own application.